**`safeguards_storage` value `none` (Anthropic PHP SDK)**

`none` is a value of `safeguards_storage`, a setting that belongs to a Workspace. The value is there for zero data retention. The Anthropic PHP SDK added `none` to Workspace `safeguards_storage` as an API feature in version 1.23.0, which was released on 2026-12-18.